**Turning browser member tools on and off without a rejected request**

To adjust which browser tools Claude gets, key each setting by a real member name such as `navigate` or `left_click`, and use only the fields `enabled` and `defer_loading` in its value. Keep `defer_loading` identical across all members that are enabled, and make sure at least one member stays enabled. Breaking any of these four rules gets an `invalid_request_error` from the Claude API. The settings live in the `configs` of the browser use toolset, `browser_toolset_20260801`.